**Tutorial I'm following uses `claude-instant-1.1`. Safe to copy as is?**

*I found an older blog post on building a chatbot with the Claude API. I figure a model ID keeps working once it's published.*

Model IDs don't last forever, and this one is gone. `claude-instant-1.1` belongs to the Claude Instant family, which was retired on November 6, 2024, along with `claude-instant-1.0` and `claude-instant-1.2`. Retired means the model is no longer available and requests to it fail. On the Claude API, the Messages API returns a 404 `not_found_error`.

Trying a sibling Instant version won't help, since all three share that retirement date. Replace the tutorial's model ID with `claude-haiku-4-5-20251001`, which Anthropic recommends in place of every Claude Instant version, and test your chatbot against it.